**One message for the file and the question**

Aisha produces a newsletter for a hiking club and wants a single-line blurb for each trail report that members send in as a PDF. Writing her Python script, she wonders whether the file and the request have to be two separate turns of conversation with Claude.

One turn is enough. In the Claude API, a user message can contain a list of content blocks. Aisha puts the document block with the PDF first and follows it with a text block that states the instruction.

```python
messages = []

add_user_message(
    messages,
    [
        {
            "type": "document",
            "source": {
                "type": "base64",
                "media_type": "application/pdf",
                "data": file_bytes,
            },
        },
        {"type": "text", "text": "Summarize the document in one sentence"},
    ],
)

chat(messages)
```

In this code, `file_bytes` is the base64-encoded PDF. `add_user_message` and `chat` are her own helper functions for adding the user message and sending the conversation to Claude.